**When a DPA review may not apply as written**

A controller, processor or group of data subjects located outside the configured jurisdiction can make a Data Processing Agreement review inapplicable as written. The reason is that GDPR, state consumer privacy laws and sectoral regimes differ materially in their privacy rules, response deadlines and lawful bases, while the review works from whatever scope the user's configuration specifies. Anthropic's anthropics/claude-for-legal repository states this caution in the privacy-legal plugin's `dpa-review` skill, under the heading "Jurisdiction assumption".